# Code review: a script that checks Plugin versions

**Purpose of the change:** a Bash job for a Claude Enterprise parent organization that fetches each Plugin through the Claude Plugins API to record its version. The author's key is a `read:org_audit` Admin API key created for all linked organizations, with no organization of its own. (The Plugins API is not offered to Claude Platform/Claude Console organizations or those with HIPAA readiness enabled.)

```bash
for PLUGIN_ID in $PLUGIN_IDS; do
  curl https://api.anthropic.com/v1/organizations/plugins/$PLUGIN_ID \
      -H 'anthropic-version: 2026-10-21' \
      -H "Authorization: Bearer $ANTHROPIC_API_KEY"
done
```

**Request shape.** The URL, the `anthropic-version` header and the bearer token match the standard curl call for Get Plugin. That part is fine.

**Blocking: missing query parameter.** A key without its own organization has to send `organization_id` on every call. Please change the URL:

```bash
curl "https://api.anthropic.com/v1/organizations/plugins/$PLUGIN_ID?organization_id=$ORG_ID" \
    -H 'anthropic-version: 2026-10-21' \
    -H "Authorization: Bearer $ANTHROPIC_API_KEY"
```

**Blocking: no pacing.** The endpoint allows 300 requests per minute. The count belongs to the organization where the key was created, and for this key, which has none, it falls on the parent. All Plugins API `GET` and validation requests draw on the same allowance, so an unpaced loop competes with other tools counted against the parent.

**Question: which version?** The PR description says "the version", but a Plugin record has both `latest_version_id` and `served_version_id`, each prefixed `pluginver_`, and they can differ. Record both, along with the boolean `served_version_pinned`. If the report lists contents, `components` gives each item's `name`, `description` and `type`, such as `skill`.